A person who was made a Claude Tag channel manager, the Enterprise plan role for setting up particular Slack channels without being an Owner, may want a list of the channels they were given. They may also notice that they can view organization and workspace settings but can't change them, which is expected for the role. Both the assigned channels and those read-only settings are found at `claude.ai/admin-settings/claude-tag`.